# True or false? A self-test on geography, price and availability for Claude Platform on AWS

Each statement concerns Claude Platform on AWS, where Anthropic runs Claude and AWS handles authentication and billing.

**1. A workspace in a US AWS region always runs inference in the US.**
False. The region determines the gateway endpoint that requests go to and the scope of IAM, CloudTrail and billing resources. Pinning inference takes the `inference_geo` request parameter (Claude 4.6 and later models) or a workspace default.

**2. Usage that costs $200 at standard pricing costs $220 in the US geography.**
True. US inference stays within US data centers and is priced with a 1.1x multiplier, and 200 × 1.1 is 220.

**3. Global inference carries a surcharge.**
False. The Global geography uses standard pricing, and inference can be routed to any Anthropic-operated data center in the world.

**4. Leaving out `inference_geo` always means `global`.**
False. The workspace's `default_inference_geo` applies first when one is configured. Only without it does the request fall back to `global`.

**5. Geography can be governed for a whole workspace.**
True. Both workspace-level controls, `allowed_inference_geos` and `default_inference_geo`, are available.

**6. Fast mode can be used on Claude Platform on AWS.**
False. It is not currently available. Neither are OpenAI-compatible API endpoints, linked billing (beta) or workload authorization grants (beta).

**7. An MCP server must be reachable over the public internet.**
True. MCP tunnels are not supported, so publicly exposed MCP servers are the only ones that work.